**Glossary: five terms behind Claude Platform workspaces**

**Workspace.** A compartment inside an organization that separates projects, environments or teams while billing and administration stay central. Its ID starts with `wrkspc_`, as in `wrkspc_01JwQvzr7rXLA5AGx3HKfFUJ`.

**Workspace-scoped resource.** An object that can be reached only from the workspace that holds it. Files created through the Files API, Message Batches created through the Batch API and Skills created through the Skills API are all of this kind. An ordinary request runs in exactly one workspace and sees nothing outside it.

**Prompt cache isolation.** The separation of prompt caches along the same boundary. On the Claude API, each workspace's caches are kept apart from those of other workspaces. Among cloud platforms, only some isolate caches by workspace, so check the platform in question before relying on it.

**Organization-level request.** A request that is exempt from the one-workspace rule. Admin API calls are an example: workspaces and organization members are managed at the organization level through that API. Its workspace endpoints accept a Console Admin API key, an access token with the `org:admin` scope, or a personal or service account key scoped to the organization, which carries only its owner's permissions. A key confined to a single workspace, including a workspace key, does not work on them.

**Default workspace.** The workspace that every organization has and that cannot be renamed, archived or deleted. It has a `wrkspc_` ID like the others. The Admin API's List Workspaces call leaves it out unless the request passes `include_default=true`. The Claude Console shows it without extra steps: the Workspaces page at `platform.claude.com/settings/workspaces` lists it, with its identifier in the **ID** column beside those of all other workspaces.